**Questions and answers: entity type in the entity-compliance skill**

*What does the skill produce?*
It maintains `compliance-tracker.yaml`, a file built from the user's entity table, works out filing deadlines by entity and jurisdiction, and shows what falls due in the next 30/60/90 days. It ships in the corporate-legal (Corporate Counsel) plugin in Anthropic's GitHub repository anthropics/claude-for-legal.

*Is knowing the state enough to set a deadline?*
No. The skill holds that the filing calendar depends on entity type and not just jurisdiction. Lumping Delaware corporations, LLCs and LPs together as a "Delaware entity" is, in its words, "a common and consequential error", since the three differ in filings, deadlines and consequences for a miss.

*What is Claude told to do about that?*
Two instructions apply. Claude should confirm the type from the entity table before it computes or reports any deadline, and it should never copy a deadline from one entity type to another within the same state.

*What do Delaware LLCs and LPs owe?*
According to the skill, neither files an annual report, and each pays a flat $300 annual tax due June 1. The LLC citation is 6 Del. C. § 18-1107(d), with a note to verify the current fee and date. The LP citation is 6 Del. C. § 17-1109, with a note to verify it as current.

*Does the rule stop at Delaware?*
It extends to every jurisdiction whose filing regimes diverge by entity type, and such a jurisdiction's reference table must be indexed by type, not just by state. The skill points to the Statement of Information cadence for California corporations versus California LLCs. It also cites the Texas franchise tax, which it says reaches corporations, LLCs and LPs with different no-tax-due thresholds.